**A shared request builder that breaks non-thinking calls**

Picture a helper function that adds the same thinking options to every Claude API call. Calls with adaptive thinking on Claude Opus 5.6 go through, while calls with thinking off (`"disabled"` or `"between_tools"`) come back as 400 errors. Switching models won't help, since every model rejects the combination. The helper has to leave one option out whenever thinking is off: `thinking.block_binding.prefix_mismatch_behavior`. That beta setting, from the header `thinking-binding-controls-2026-08-01`, controls how the API treats thinking blocks whose preceding content has changed.